# Troubleshooting questions for the Claude Code iMessage plugin

**Why does the server quit at once with `authorization denied`?**
The plugin lacks Full Disk Access. Its data file, the Messages database `chat.db`, is protected by macOS TCC, and the permission belongs to whichever app launched bun: Terminal.app, iTerm, Ghostty or an IDE. macOS normally prompts on the first read, and clicking Allow is enough. If Don't Allow was clicked, or no prompt appeared, add the terminal manually in System Settings → Privacy & Security → Full Disk Access.

**The plugin is installed, so why doesn't it connect?**
Installing is done inside a Claude Code session, with no environment variables needed:

```
/plugin install imessage@claude-plugins-official
```

That step alone does not connect the server. Exit the session and relaunch with the channel flag, then check that `/imessage:configure` tab-completes:

```sh
claude --channels plugin:imessage@claude-plugins-official
```

**A friend texted and nothing happened. Is that a fault?**
It is the default behavior. The plugin uses an `allowlist` policy because it reads a personal `chat.db`, and senders who are not listed are dropped silently without an auto-reply. Add the friend's handle, either a phone number or an Apple ID email:

```
/imessage:access allow +15551234567
```

**Why can't the assistant tapback, edit a message or reply in a thread?**
The plugin sends through AppleScript, which can send messages but cannot perform those three actions. They require Apple's private API. For users who need them, the plugin's README suggests looking at BlueBubbles, which requires disabling SIP.